Three developers share a support-chatbot project, on zsh, bash and Windows. Each morning they paste their Claude secret into a fresh terminal, because yesterday's value is gone.

The `ant` CLI, Anthropic's command-line tool for the Claude API, reads its key from the `ANTHROPIC_API_KEY` environment variable. Saving that variable permanently ends the daily paste. The zsh user appends an export line to the startup file and reloads it:

```bash
echo 'export ANTHROPIC_API_KEY=sk-ant-api03-...' >> ~/.zshrc
source ~/.zshrc
```

For bash, the steps are identical with a different file:

```bash
echo 'export ANTHROPIC_API_KEY=sk-ant-api03-...' >> ~/.bashrc
source ~/.bashrc
```

On Windows the tool is `setx`:

```powershell
setx ANTHROPIC_API_KEY "sk-ant-api03-..."
```

The Windows developer needs one more step: the change takes effect in a new terminal, so they open one before running `ant`.